# Predict the outcome: six requests that use `transformations` in the Claude API

In each scenario, a "marked" image is an image block containing `"transformations": { "oversized_image": "error" }`, which asks the API to reject the image instead of shrinking it.

**1. A marked 1920×1080 image goes to a high-resolution-tier model only.**
Accepted. That size fits within the high-resolution tier, so no resize is needed.

**2. The same image goes to a standard-tier model.**
Rejected with a 400 `invalid_request_error`, because the standard tier would reduce it to 1456×819.

**3. The request names one model from each tier.**
The limits of every named model enter into the check, so the standard-tier model's limits count. How marked images interact with the server-side fallback beta belongs to that feature, but one guarantee covers all of its modes: a marked image is never served resized.

**4. The API cannot work out a marked image's dimensions.**
Rejected, not passed through. The message differs from the resize error and reports that the source dimensions could not be determined.

**5. A marked base64 image and a marked URL image are sent, separately, to the Token counting endpoint.**
The embedded base64 image is checked just as the Messages API would check it, which shows before inference whether it fits unresized. The URL image is rejected outright, since counting does not fetch images supplied by URL or file ID. Its size check happens only at Messages time.

**6. A developer puts `transformations` on a `document` block holding a PDF.**
The `document` block does not accept the field, and PDF pages are rasterized server-side at sizes outside the developer's control. An image block placed inside a document's content takes the field normally.